A support team lead asks Claude to push a small update to the team's Slack agent. The update stops with the message `refusing to apply`, and her first thought is to override it and move on.

In the Slack × Claude Managed Agents quickstart (anthropics/claude-quickstarts), `ant apply` is the command that pushes local file edits onto the provisioned agent and environment. When it prints `refusing to apply`, a resource was changed or archived in the Console. A colleague might, for instance, have edited the agent there.

The quickstart's CLAUDE.md tells Claude how to handle this case: show the user the reason before reaching for `--force`. The team lead therefore gets to read why the command refused, and can check what happened in the Console before any decision about `--force` is made.